Whether the Anthropic TypeScript SDK tries a Claude API request again, and how long it pauses first, can both be directed by the response. The pause between attempts is either a short exponential backoff or the duration given in a `retry-after` header. The yes-or-no choice normally rests on the status, such as 429 or a 5xx code, but a header set to `true` or `false` takes precedence when it is present. That overriding header is `x-should-retry`.